The path `client.beta.organization.rbac_groups` holds the Claude Enterprise group methods in the Anthropic Python SDK, and it includes `beta`. Invite methods for the same Admin API do not: they are `create`, `list`, `retrieve` and `delete` on `client.organization.invites`. Listing groups needs an Enterprise Admin API key that can read groups, such as one with `read:rbac_groups`.

```python
client = anthropic.Anthropic()

for group in client.beta.organization.rbac_groups.list(limit=20):
    print(group.id, group.name, group.source_type)
```